# The custom-tool round trip in Claude Managed Agents

Claude Managed Agents runs the agent loop and sandbox on Anthropic's side, while your application executes custom tools. Each call therefore makes a round trip over the session's event stream. The Claude Cookbook's MongoDB Atlas fraud-review agent shows this with the Python SDK's `client.beta.sessions` methods.

The trip begins when the stream delivers an `agent.custom_tool_use` event, which has an `id`, the tool's `name` and its `input`. The session then pauses. A `session.status_idle` event follows with `stop_reason.type` equal to `"requires_action"`, and the session waits until the application replies.

The idle event identifies the waiting calls by ID in `stop_reason.event_ids`. The name and input came with the earlier event, so the cookbook saves each tool-use event in a dict called `pending`, keyed by `ev.id`, and looks the listed IDs up there.

The reply is a `user.custom_tool_result` event:

```python
def send_result(custom_tool_use_id, result):
    client.beta.sessions.events.send(
        session_id=session.id,
        events=[
            {
                "type": "user.custom_tool_result",
                "custom_tool_use_id": custom_tool_use_id,
                "content": [{"type": "text", "text": json.dumps(result)}],
            }
        ],
    )
```

`custom_tool_use_id` is the `id` of the `agent.custom_tool_use` event being answered, and the result travels as JSON text in a text block. Once it is posted, the session resumes.

This shape determines where database access happens. In the fraud-review agent, tools such as `get_transaction` and `detect_fraud_ring` are backed by host-side handlers, functions that run `pymongo` in the application's own process. The agent receives the handler's result, and the MongoDB credential never leaves that process.